**Q: New to Claude Code's Code Review. Which branch should `REVIEW.md` live on, and do I need to configure anything else?**

Put `REVIEW.md` at the repository root, merge it into your default branch, and protect that branch. `REVIEW.md` holds instructions for reviews alone: what to flag, at what severity, and what to skip.

Protection matters because a review that reads the copy on a protected default branch honors root-file instructions that lower severity, exclude paths, files, or classes of issue, and cap nit comments. It also reads included files and most subdirectory `REVIEW.md` files.

On the default branch, either a classic branch protection rule or a ruleset counts. A ruleset needs **Restrict updates**, or **Require a pull request before merging** with at least one required approval.